Motley AI's listing in the Claude marketplace sets two limits on how Motley handles data. First, Motley reads only the data sources that an organization connects. Second, it does not change the data in the organization's databases. The plugin's role is to give Claude a semantic layer of shared metric definitions over those connected sources.